An observability engineer notices that a hook in his company's own Claude Code plugin, meant to adjust records on their way to the collector, never runs. A colleague's personal hook on the same stream is silent too.

Both follow from the sec-default mod. A `telemetry.log` record whose `to` is `collector` continues past the user tier, regardless of who set the collector up or which plugin logged the record. It reaches the exporter as the organization's tiers and the built-ins leave it. The user tier is where a person's installed plugins sit, so the colleague's hook does not run where sec-default is seated. The same holds for an organization's plugin left in the `user` tier, so the engineer should check which tier the company plugin occupies.